The Developer API key, which the Claude Console labels simply "API key", is the Claude API credential to supply when a tool asks you for a key. It is also the choice for a server with no identity provider. Its reach is flexible: a Developer API key can cover one workspace or several, whereas CLI sign-in, Workload Identity Federation and App Attest are each limited to one workspace in your organization.